Finding the correct path name and learning an orchestration pattern are separate jobs in the rest-api skill of the Zoom plugin, a partner-built Claude plugin in Anthropic's knowledge-work-plugins repository. Orchestration patterns belong to the `examples/` folder, which should not be treated as canonical for path names. Discovery and inventory of Zoom Healthcare API endpoints belong to a file whose methods and paths, by its own account, are generated from the official Zoom API Hub `paths` object: `skills/rest-api/references/healthcare.md`.